**Two additions from one beta header: `thinking-binding-controls-2026-08-01`**

`thinking-binding-controls-2026-08-01` is the beta header that gives a Claude API request control over, and visibility into, failed prefix checks. The prefix check runs on models with preserved thinking, such as Claude Opus 5.6. It fails when `system`, `tools`, or an earlier message changed after Claude produced a thinking block. With the header, the request can carry `thinking.block_binding.prefix_mismatch_behavior`, which chooses what happens to a failing block, and the response gains an `input_transformations` array.